An analyst at a logistics company has an agent that summarizes shipment reports. It needs the rest of its tools, but it has no reason to look things up on the web, and she wants that one ability switched off without changing the toolset's general settings.

In the Anthropic Terraform provider, the `anthropic_beta_agent` resource defines this Claude Managed Agents agent, and `agent_toolset_20260401` is the toolset in its `tools` list. The Boolean `tools.agent_toolset_20260401.configs.web_search.enabled` sets whether the web search tool is enabled and available to Claude. It overrides the toolset's `default_config` setting, so the value given for web search wins over the default.

```terraform
# under tools.agent_toolset_20260401.configs
web_search = {
  enabled = false
}
```

The attribute is optional. Setting it to `true` works the other way and makes web search available regardless of what `default_config` says.